**Documenting the "none of the above" case**

A cruise line's developer is drawing a flowchart of how Claude's outbound calls are decided. She is stuck on the last box: a request that no rule describes.

In Claude Tag, requests pass through Agent Proxy, the network layer. If no domain entry (an allow or block rule in a Bundle) and no credential matches, Agent Proxy follows the network access setting of the channel's environment, the sandbox that Claude works in.

The chart needs one branch before that box. If an entry names the host and allows only some methods, which is the default, or only some paths, Agent Proxy refuses unmatched requests to that host. With a default allow entry for `status.example.com`, a `POST` to it is refused even where the environment would permit it. Entries are managed with the Claude Tag API, a beta for Claude Enterprise organizations only.